To share a deck by link from Claude and then see who engaged with it, a user needs tools for both the links and their visits. On the link side there are `create-presentation-link` and `list-presentation-links`. For engagement there are `get-presentation-link-analytics`, `get-presentation-link-visit` and `list-presentation-link-visits`. This set of five comes with the Pitch plugin, as shown in its Claude marketplace listing.